**Got a 400 after setting `oversized_image` to `"error"`. What now?**

That `invalid_request_error` from the Claude Messages API means an image block with `"transformations": {"oversized_image": "error"}` would have been resized. The message gives the image's current dimensions and the largest ones that fit. A 1920×1080 image sent to a standard-tier model produces:

```text
messages.0.content.0: image dimensions 1920x1080 exceed the maximum image size of a model named on this request and would be downsized to 1456x819; scale the image to at most 1456x819 or set the image's oversized_image setting to "downsize"
```

Scale the image to the reported target, here 1456×819, and send the request again. That target keeps your aspect ratio and is the biggest size accepted by all models that the request names.